Before bed, Noor left Claude Code paused on a claude.ai usage limit and closed her laptop. In the morning the limit had long since reset, but the task had not moved.

When a limit resets while the computer sleeps for more than about 30 minutes, Claude Code waits for her to press `Enter` and does not continue by itself. The `Notification` hook reports this with the type `quota_auto_resume_stale`. After a shorter sleep, the task continues and `quota_auto_resume_fired` fires instead.

`quota_auto_resume_fired` marks Claude Code continuing a task that a usage limit paused. That happens at the reset, or earlier if something she does in Claude Code during the wait makes usage available again, such as adding usage credits, upgrading her plan, or switching models, subject to a model-setting exception. Both types require Claude Code v2.1.234 or later, and a matcher on each tells her whether work resumed or needs a keypress.